# Sending `prefix_mismatch_behavior` from an Anthropic SDK

`prefix_mismatch_behavior`, the field under `thinking.block_binding` that can be set to `"drop_block"` so invalid thinking blocks are dropped, depends on a beta. In Anthropic's SDKs, call the beta Messages method and pass `thinking-binding-controls-2026-08-01` as the beta. Over HTTP, the header looks like this:

```text
anthropic-beta: thinking-binding-controls-2026-08-01
```

Should the Claude API's error continue to ask for the header, it didn't arrive with the request. The field concerns models with preserved thinking, for example `claude-fable-5-1`.